**Knowing a diagram but freezing when timed**

Kenji, an undergraduate business major, can sketch a profitability tree from his flashcards. In mock interviews, with someone watching, he forgets what to compute on each branch.

Claude can go deeper on one specific framework as a follow-up in case practice. The purpose is to learn an analytical technique and how to apply it effectively when being tested or under pressure. Continuing the conversation that holds his uploaded case, Kenji writes:

"Walk me through how to use a profitability tree for this case. What should I be calculating at each branch? Show me what insights I'm looking for at each level."

The prompt ties the framework to his case and asks for two things: the calculation at each branch and the insight at each level. He can name a different framework the next time another technique gives him trouble.